**Forum thread: "My memory listing crashes when I print each document's text"**

**Question.** I'm building a viewer for a Claude Managed Agents memory store that holds my tutoring agent's lesson notes. I call `GET /v1/memory_stores/{memory_store_id}/memories` with the beta header `agent-memory-2026-07-22`, loop over the results and print `content`. Some items break the loop. What am I missing?

**Accepted answer.** Two properties of ListMemories can cause this.

First, the result type is a union, `Memory | MemoryPrefix`. Only the `Memory` items are documents, so your loop has to tell the two kinds apart before treating an item as a note. The call also takes `path_prefix` and `depth` if you want to narrow what comes back.

Second, `view` determines whether `content` is filled in. List endpoints accept `"basic"` or `"full"`, so state which you want:

```http
GET /v1/memory_stores/{memory_store_id}/memories?view=full
```

Alternatively, show a list first and fetch the text on click. GetMemory (`retrieve` in the SDK) defaults to `"full"`, so a single read brings the content without an extra parameter.

**Follow-up from the asker.** What else can the viewer call, and how large can a note get?

**Reply.** A store is the workspace-scoped container that survives across sessions, and each memory in it is a text document capped at 100KB. Five operations work on memories, spread over two URLs. The collection URL that you already use handles ListMemories (`GET`) and CreateMemory (`POST`). The item URL, `/v1/memory_stores/{memory_store_id}/memories/{memory_id}`, handles GetMemory (`GET`), UpdateMemory (`POST`) and DeleteMemory (`DELETE`).